Stall detection is a safeguard that Twilio's Michael Carpenter added to the Feature Factory, his Claude Code development system. He said it came from surveying other autonomous coding systems and finding that nobody relied on fixed turn limits. It works by pattern detection: the same tool called three times with the same input means a stall, alternating patterns mean oscillation, and no file changes means idle.